To have Zoom Team Chat messages appear under a bot rather than a user, an integration uses `client_credentials` for auth and works with the `/v2/im/chat/messages` endpoint family. The API behind this setup is the Chatbot API. In the Zoom plugin for Claude, kept at `partner-built/zoom-plugin` in Anthropic's knowledge-work-plugins GitHub repository, the Team Chat get-started guide names this option the bot type.